Clerks at a freight broker keep seeing raw codes like "ltl" and "ftl" when the company's Model Context Protocol (MCP) server asks them to choose one shipment type. The developer, Hana, needs the codes sent back but wants readable names on screen.

`TitledSingleSelectEnumSchema` fits. MCP proposal SEP-1330 (created 2025-08-11) defined it as a single-select enum with titles and as the standards-compliant replacement for the legacy `enumNames` property. Its TypeScript shape is `{ type: "string"; title?: string; description?: string; oneOf: Array<{ const: string; title: string }> }`. In each entry, `const` is the enum value and `title` is its display name.

```json
{
  "type": "string",
  "title": "Shipment type",
  "oneOf": [
    { "const": "ltl", "title": "Less than truckload" },
    { "const": "ftl", "title": "Full truckload" }
  ]
}
```

SEP-1330 is a historical record, so Hana should check the current MCP specification for binding requirements.